Each node of a cluster behind a timetable-building agent for a dance school answers name lookups locally. As soon as the developer cuts the agent off from the internet, its pods stop starting. In self-hosted Claude Managed Agents, a sandbox pod in `egress.mode: closed` doesn't start if it can reach a DNS server on its node, and this holds on any kind of Kubernetes cluster.

Turn that server off. NodeLocal DNSCache is one such server, and it can answer at the cluster DNS address as well as its own. On Azure Kubernetes Service (AKS), turn off LocalDNS. AKS also has its own requirements for `closed` mode, which must be met first. Afterward, update any `gke.dns` value in `cma-values.yaml` so that it matches the cluster's new DNS setup.